**Pre-launch checklist for a recurring Managed Agents job**

Work through these items before scheduling a job on Claude Managed Agents, a beta API that needs `anthropic-beta: managed-agents-2026-04-01`.

**Environment (the runtime settings)**
- The CreateEnvironment body has its required `name`; `description` is optional, and `metadata` holds key-value pairs.
- `config.type` is either `cloud` or `self_hosted`.
- `config.networking.type` is `unrestricted` or `limited`. Because networking is a union type, check the SDK types for the variant in use.
- `config.packages` is written as an object.

**Trial session (one run of the agent, created directly)**
- `model`, `system`, `tools`, `mcp_servers` and `skills` are set on the agent, or else inside `{type: "agent_with_overrides", id, version?, ...}` when only this session should differ.
- If the trial overrides `model` and the agent pins `inference_geo`, the override repeats that value. An `inference_geo` in the override is applied, whereas dropping it removes the agent's pin for the session.
- If the trial overrides `model`, the override names `effort` unless the model's default level is wanted, since the agent's `effort` is not inherited.

**Deployment (the resource that fires sessions on a schedule)**
- The required `agent` and `environment_id` are present.
- `schedule` has `type`, `expression` and `timezone`.
- `initial_events` contains the instruction for the job.

```json
{
  "name": "Weekly dependency report",
  "agent": "agent_abc123",
  "environment_id": "env_abc123",
  "initial_events": [
    { "type": "user.message", "content": [{ "type": "text", "text": "Write the weekly dependency report." }] }
  ],
  "schedule": {
    "type": "cron",
    "expression": "0 20 * * 5",
    "timezone": "America/New_York"
  }
}
```